**Which caching gaps does Anthropic's example performance slash command flag?**

Four of them are listed under the Caching heading in performance-optimization.md, the sample custom command for Claude Code in Anthropic's guide to CLAUDE.md files, published November 25, 2025. Claude is told to check for missing HTTP caching headers and for the lack of an application-level caching layer. It is also asked to notice pure functions that have no memoization and static assets that have no cache busting. The wording in the file is:

```markdown
### Caching
- Missing HTTP caching headers
- No application-level caching layer
- Absence of memoization for pure functions
- Static assets without cache busting
```